**Decision Guide: Should This Diligence Category Go to Luminance or Kira?**

These questions follow the rules of ai-tool-handoff, a skill in the corporate-legal plugin of Anthropic's claude-for-legal repository that manages handoffs to bulk contract-review tools.

**1. Does the team have a tool configured?** Look at "AI-assisted review" in `~/.claude/plugins/config/claude-for-legal/corporate-legal/CLAUDE.md`. It records the tool (Luminance, Kira or none), its clause types, the trust level (use as-is, spot-check or full re-review), and who loads and who QAs. If it shows no AI tool, stop here, because the skill does nothing and diligence-issue-extraction handles everything directly.

**2. Can native review do the job?** Try `/corporate-legal:tabular-review` first. For work the user's environment can handle, such as a few hundred documents with a defined column schema, the skill says it sets up faster, costs nothing per document and keeps the work product local. Continue toward a handoff when the corpus is genuinely too large, the team already holds a license and workflow, or the matter requires a validated provenance chain.

**3. Are all three conditions met?**
- The category holds more than 50 documents. Below that, reading them is faster.
- The target is a clause type the tool handles well: change of control, assignment, exclusivity, MFN (most favored nation), termination or auto-renewal.
- The documents are reasonably uniform, not a mix of contracts, letters and board minutes.

**4. Does an exclusion apply?** Keep back bespoke or heavily negotiated documents. Keep back side letters and amendments too, since they depend on context and tools miss how they interact with the main agreement. Any question of the form "what does this mean for the deal", as opposed to "does this clause exist", also stays out of the handoff.